Take three prompts of 400, 900 and 1,500 tokens in an application that uses prompt caching. On Claude Opus 4.8, only the 1,500-token prompt is long enough to cache. After a move to Claude Fable 5.2, the 900-token prompt can create a cache entry too, without any edit to the code, while the 400-token prompt remains too short. Prompts near the threshold should be reviewed during migration, because the minimum cacheable prompt length drops from 1,024 tokens to 512 tokens.